Agents built with Claude attract developers because of their flexibility. An agent is Claude given a goal and a set of tools instead of a fixed sequence of steps. A developer can build one agent once, make sure it works reasonably well, and then deploy it to handle a wide variety of tasks. Claude Academy's course on Claude with Google Cloud's Vertex AI attaches a warning to this appeal: the approach has significant drawbacks in reliability and in cost.